**The one silent loss that leaves no entry**

Code that never returns thinking to the Claude API loses earlier reasoning and leaves no entry behind; the way to catch it is to inspect your requests for `thinking` blocks. Other errorless losses on models with preserved thinking, such as `claude-opus-5-6`, can be traced. Switching models, moving to another account, a batch item, and `"drop_block"` (the `prefix_mismatch_behavior` value that discards invalid thinking) each produce an entry, provided the request carries the right beta header. That header value is `thinking-binding-controls-2026-08-01`.